**An existing Azure key that is too short**

To save a step, the developer of a parts-catalog assistant picks a 128-bit AES key already sitting in the company's Azure vault and offers it to Anthropic. The Claude Console answers **Connection failed**.

Verification of customer-managed encryption keys (CMEK) on Azure Key Vault rejects an unsupported key type or an AES key shorter than 256 bits. The fix is to create a key of a supported type and add that key instead.

Three other causes can affect the replacement key:

- The key's current version must carry the correct organization tag.
- A new role assignment can take a few minutes to come into effect, so waiting and trying again may be enough.
- The vault's network rules may block Anthropic; compare them with the vault settings Anthropic needs.